Someone who records an accepted risk, or any other attestation, on the claude.ai Security posture page ends up with either a time-limited statement or an open-ended one. The open-ended form results when that person chooses it during the save. Otherwise the statement about the control is given a limit that falls 90 days after the save. Security posture calls this limit the attestation's end date.